**`budget` in a Managed Agents deployment**

`budget` is an object shown on a Claude Managed Agents deployment (beta), a configured instance of an agent, in the example response of the Claude API's Get Deployment endpoint. It has `"type": "limit"` and a `max_list_cost` object with an `amount` and a `currency`. The `amount` is a string counted in cents, so `"2500"` with `"USD"` is $25, not $2,500.

```json
"budget": {
  "max_list_cost": {
    "amount": "2500",
    "currency": "USD"
  },
  "type": "limit"
}
```